A product manager choosing a model for a code-writing feature wants to hear from a company that already runs one in production. One such account comes from Bolt.new, which integrates Claude into its browser-based development platform.

Eric Simons, CEO and Co-founder of Bolt.new, was quoted in Anthropic's August 12, 2025 announcement of 1M token context for Claude Sonnet 4: "Claude Sonnet 4 remains our go-to model for code generation workflows, consistently outperforming other leading models in production. With the 1M context window, developers can now work on significantly larger projects while maintaining the high accuracy we need for real-world coding."

The comparison with other models is Simons's own assessment of Bolt.new's production experience at that date. His second point concerns project size: the larger window let developers take on bigger projects while keeping accuracy high.